**Why a one-block citation ends at 1**

A Claude citation that covers only the first block of a custom content document shows the numbers 0 and 1, which can look like two blocks. It is one. Positions in the developer's list of content blocks are numbered from zero, and the range stops just before the ending number. For a document holding "First chunk" and "Second chunk", the pair 0 and 1 selects "First chunk" alone. These values are `start_block_index` (0-indexed) and `end_block_index` (exclusive) in a `content_block_location` citation from the Messages API.